**`distinct_session_count` and `distinct_conversation_count` under the new session rule**

The List User Activity endpoint of the Claude Enterprise Analytics API reports `sessions.distinct_session_count` and `chat.distinct_conversation_count`, where `sessions` and `chat` are objects in `chat_cowork_unified_metrics`. The session rule announced November 20, 2026 for Chat and Cowork unified affects both fields. `sessions.distinct_session_count` can be higher, or lower for some users. `chat.distinct_conversation_count` can be higher, because a chat counts there on each day that it gets a message, even a message that counts in `sessions`.